**Body on one cloud, header on another**

An end customer's ID travels in the request body on Amazon Bedrock, yet in the `anthropic-user-profile-id` header on Claude Platform on AWS. That difference is one of three that come from the cloud platform used to reach Claude. The other two are where the customer records are created (which organization holds them) and which accounts or projects need linking to that organization before requests are sent. The feature in question is user profiles, and its setup steps should be looked up per platform.